# A pairing session: connecting a new MCP server through the tunnel

*Two engineers work on a Helm install of the Claude Enterprise MCP tunnel stack. `mcp-proxy`, the stack's proxy, refuses a new `https://` route.*

**Lena:** The log says `IP validation failed` for the billing server. Can I set `disable_ip_validation` and move on?

**Omar:** No. That check protects the proxy from server-side request forgery. Disabling it removes the protection, and so does allowing `0.0.0.0/0`. First tell me whether the address is legitimate.

**Lena:** It's 100.64.12.40, from our cluster's Service range. The range is outside RFC 1918.

**Omar:** Then leave validation on and allow it in `upstream.allowed_ips`, using the narrowest range that covers it.

**Lena:** That's `100.64.12.0/22`. Is one line enough?

**Omar:** Our other servers use `10.0.0.0/8`, and your list replaces the defaults, so include that range too. We already have an `upstream` key under `gateway.config`. Merge into it and don't add a second one. On Docker Compose you'd do the same at the top level of `config/mcp-proxy.yaml`.

**Lena:** What about TLS? The existing block has no `tls` key.

**Omar:** An `https://` route needs one of two settings. `include_system_cas: true` trusts public CAs and any CA added to the image, but it defaults to `false`. The alternative is `ca_file`, which has no default and points to a CA bundle that we'd mount in the proxy's container. Billing has a publicly issued certificate, so use the first.

```yaml
gateway:
  config:
    routes:
      billing: https://billing.corp.example:443
    upstream:
      allowed_ips:
        - 10.0.0.0/8
        - 100.64.12.0/22
      tls:
        include_system_cas: true
```

**Lena:** The `billing` route sits with our other routes, and `values.yaml` is saved.

**Omar:** Now apply the change to put the ranges in use.